`GET /v1/organizations/federation_rules`, the Claude API's List Federation Rules endpoint, requires an OAuth access token that carries the `org:admin` scope. Admin API keys are not accepted on this endpoint. The token goes in the `Authorization: Bearer` header, and it can come from `ant auth login --scope org:admin` or from a workload identity federation rule.